**Calling a model from a Claude Code hook: a working example**

A hook author who wants to make an independent model call from a hook, then return its output to the running Claude Code session, can study an existing implementation. The security-guidance plugin does exactly this when it sends a diff to a separate Claude review and re-prompts Claude with the findings. Its code is on GitHub at `https://github.com/anthropics/claude-plugins-official/tree/main/plugins/security-guidance`.